**Creation tools in the Sumsub integration**

The Sumsub integration for Claude has three creation tools among the 18 that its Claude marketplace listing shows:

```
applicant_create_individual
applicant_create_company
verification_link_create
```

Two of the names refer to applicants, one for an individual and one for a company, and the third refers to a verification link. The same listing says users can onboard applicants and generate verification links in plain language after connecting their Sumsub account.